**Swap the model name to approximate advisor input**

Changing `model` to the advisor model while keeping the messages unchanged is how a developer gets a rough input figure for the stronger model behind Claude's beta advisor tool. The extra step is needed because counting the original request covers the executor's first iteration and nothing else. From a terminal the command is `ant beta:messages count-tokens`. TypeScript code calls `client.beta.messages.countTokens()`, Python code calls `client.beta.messages.count_tokens()`, and raw HTTP uses `POST /v1/messages/count_tokens`. All of these are the token counting feature.